**How Claude Code enforces `CLAUDE_CODE_TOOL_MEMORY_LIMIT`**

`CLAUDE_CODE_TOOL_MEMORY_LIMIT` (Linux and WSL, Claude Code v2.1.233 or later) caps tool command memory through a memory cgroup. If Claude Code cannot set the cgroup up, commands run uncapped, and the debug log from `claude --debug` gives the reason. The first process Claude Code starts settles the outcome: the cap is on, or it is off because of an off value or a failed setup. That outcome holds until you relaunch, so a changed value, a removed value, or a repaired setup takes effect only after launching `claude` again.